Tomasz, a network engineer at a county records office, has been asked to keep staff on the office's own Claude for Government account. He wants to know which piece of equipment does the work and what it has to send.

The feature is tenant restrictions, and it runs on the agency's network appliance. That can be a forward proxy, a secure web gateway, or a similar device that can inspect and modify HTTPS traffic. On every request it forwards to Claude for Government, the appliance injects an `Anthropic-Allowed-Tenant-Ids` header whose value is a comma-separated list of tenant IDs:

```text
Anthropic-Allowed-Tenant-Ids: umb_00000000-0000-4000-8000-000000000000
```

Tomasz replaces the sample value with his office's tenant ID. His appliance must remove any copy of the header sent by the client before setting its own, and it needs TLS inspection on these hosts to add the header.